Dmitri has written a sample project that exposes a real bug in the Anthropic SDK for TypeScript. The fix will come later, and he wants to commit the project without turning every ecosystem test run red.

The optional `knownFailure` field in the project's `project.json` handles this. It states why the project currently fails because of an SDK bug. With the field set, a failing step reports `XFAIL` instead of failing the run. A failing install is not excused and still fails the run.

Once the step passes, the project reports `XPASS`, and that result does fail the run, so that the field gets removed. Dmitri should also put the failing step last in `steps`, so the other steps still run.